A film-production company is rebuilding its location-research helper on Claude Managed Agents. The earlier version called the Messages API and never specified how many tokens Claude should spend. The developer plans to leave it unspecified again and expects the same behavior.

That expectation is unsafe. The control is effort, which trades response thoroughness against token use. When effort is unset in Managed Agents a default level applies, and for some models that default differs from the Messages API default.

Naming the level explicitly removes the guesswork. Managed Agents accepts `effort` in two places: on the agent's model object, or in a session's model override. This differs from the Messages API, where the value goes in `output_config.effort` on each request. The developer should pick the level the helper needs and write it in one of those two Managed Agents locations.